A senior partner has three minutes between meetings and wants to know how a household's private investments stand before he walks in. In Anthropic's Claude for Financial Advisors plugin, the `/alts-brief` skill puts that answer at the top of the brief as an Executive Summary. The summary runs two or three sentences in plain English on the household's alternative-investments ("alts") picture, and it includes how that picture sits against the IPS target, the allocation target the alts are measured against. It goes above the analysis, and the chat reply opens with the same text. When a platform read returned nothing, or the target is unknown, the skill has Claude say so in the summary itself, so the partner is never handed a description of a picture that the brief doesn't hold.